**Where do files, artifacts, and skills appear in a Compliance API session transcript?**

*I'm writing a parser and need to know where to look.*

Look mostly at the tool calls. In both local sessions (on users' machines) and remote sessions (in the cloud), file names and the text contents of files surface through tool-call inputs and outputs. Generated artifact content sits inside tool-call inputs.

Skills differ between the two. Remote transcripts include skill content. Local transcripts include it when the client sends it as message content, and it isn't distinguished from other user text, so your parser gets no marker separating the two. Tool inputs and tool result text are truncated to 10,000 bytes each by default.